**Q: My cofounder and I each have Claude Max. Can we point both plans at our company's Console organization and get $200 in one balance?**

That setup isn't possible. The link between a Claude Max, Ultra, or Team plan and a Claude Console organization is one-to-one: a plan links to a single organization, and an organization can receive API credits from a single plan. Once one of your Max plans is linked to the company organization, the other plan's $100 USD would need a different organization.

Decide who links where before either of you claims, and pick the organizations you intend to build in. The linked organization isn't something you can change yourself. Changing it later requires contacting support.